Each semester, a university's technology coordinator sets up a new Zoom collection of accounts for every department, renames a few, and removes the old ones. She wants to automate the cycle and needs the permissions for those basic operations.

Zoom calls these collections groups. The granular OAuth scopes reference in the partner-built Zoom plugin for Claude (anthropics/knowledge-work-plugins) gives one scope, or OAuth permission string, per core group operation, each listed with an `:admin` or `:master` suffix:

```
Create a group   group:write:group:admin        group:write:group:master
Get a group      group:read:group:admin         group:read:group:master
List groups      group:read:list_groups:admin   group:read:list_groups:master
Update a group   group:update:group:admin       group:update:group:master
Delete a group   group:delete:group:admin       group:delete:group:master
```

Creating uses the verb `write`, while changing an existing group uses `update`. Listing has its own resource name, `list_groups`, separate from the `group` used to fetch one.